Kwame is winding down a prototype and wants its workspace detached from a rule in his Anthropic organization's federation setup. He copied his earlier Go line that attached the workspace, changed the method name, and left the rule's ID in second position. The code compiles, because both IDs are strings, but the argument is the wrong one.

In the Anthropic Go SDK, `client.Organization.Federation.Rules.Workspaces.Remove` takes the workspace ID as its positional string. This differs from its siblings `List` and `Add`, which take the federation rule ID there. `Remove` also takes a body of type `anthropic.OrganizationFederationRuleWorkspaceRemoveParams`, calls DELETE /v1/organizations/federation_rules/{federation_rule_id}/workspaces/{workspace_id}, and returns `*anthropic.OrganizationFederationRuleWorkspaceRemoveResponse`.

```go
// Add takes the rule ID:
added, err := client.Organization.Federation.Rules.Workspaces.Add(ctx, federationRuleID, addBody)

// Remove takes the workspace ID:
removed, err := client.Organization.Federation.Rules.Workspaces.Remove(ctx, workspaceID, removeBody)
```